If an app on the Zoom Video SDK for Linux relies on the bundled Qt, its runtime setup includes five extra symlinks in `lib/zoom_video_sdk`. Each gives a `.so.5` file a plain `.so` name with no version number. The Linux guide in the partner-built Zoom plugin uses one pattern for all of them:

```bash
ln -sf libQt5Core.so.5 libQt5Core.so
```

Besides libQt5Core, the same command form applies to libQt5Gui, libQt5Network, libQt5Qml and libQt5Quick.